**Which models does the "omit sampling parameters" watermark advice cover?**

*Heard you should drop temperature and friends to keep Claude's watermark. Which models?*

Anthropic's text watermark is the mark carried by text from supported Claude models. The guidance for developers who need it is to omit `temperature`, `top_p`, and `top_k` from requests, and it applies to six models:

- Claude Opus 4.6
- Claude Sonnet 4.6
- Claude Opus 4.5
- Claude Sonnet 4.5
- Claude Haiku 4.5
- Claude Opus 3, where model access is on request

This list defines the scope of the sampling guidance. The models and platforms that the watermark itself covers are listed separately, in Anthropic's support article "How Claude marks AI-generated content".